**Declaring a resource outside the standard folders**

A resource file doesn't have to sit directly in `agents/`, `environments/`, `memory_stores/`, `deployments/`, or `vaults/` for `ant apply` (`ant` CLI 1.30.0 or later) to recognize it. Starting the file name with the kind works as the last resort: `environment_staging.md` is read as a Claude API environment. That fallback ranks below the directory and never applies to vaults. The signal that outranks both the folder and the name is a top-level `type` field inside the file, which `ant apply` checks first.